**Test structure of the Claude Code base action**

The Claude Code base action, which lives in the `base-action` directory of anthropics/claude-code-action and runs Claude Code within GitHub workflows, has three kinds of tests. Unit tests cover the configuration logic. Integration tests cover prompt preparation, the component in `src/index.ts` that runs Claude Code with specified arguments. Full workflow tests are defined in `.github/workflows/test-base-action.yml`.